# A conversation about zero data retention for Claude Opus 5.6 on Amazon Bedrock

A new engineer is reading up on Bedrock's `bedrock-runtime` endpoint and brings her questions to a colleague.

**Priya:** Why does Claude Opus 5.6 come with retention conditions at all?

**Tom:** It's one of the Covered Models. Those need 30-day data retention, except for customers who qualify to use them with zero data retention. An account that neither Anthropic nor AWS has confirmed can run Opus 5.6 only in a Bedrock mode that retains prompts and responses. `aws_review` is one such mode.

**Priya:** How would a customer find out if they qualify?

**Tom:** By asking their account team. One route is Enterprise Frontier Safeguards on Amazon Bedrock. If you're eligible for it, your own use of Opus 5.6 can qualify.

**Priya:** I assumed that meant setting up an Amazon S3 bucket.

**Tom:** No bucket is needed for this. Someone who has one connected already should ask AWS whether this model's data goes into it. And eligibility isn't proof: get AWS to confirm that zero data retention is on for the account before depending on it. The Cyber Verification Program is a separate matter with its own requirements.

**Priya:** What does a team that needs zero retention do while it waits?

**Tom:** It stays on Claude Opus 5.5 until the AWS or Anthropic account team confirms the account.

**Priya:** Is AWS GovCloud (US) the same?

**Tom:** No. There, Opus 5.6 is offered with zero data retention only, and only to customers eligible for Enterprise Frontier Safeguards. They don't set up Enterprise Frontier Safeguards to get in. The AWS account team is who tells you whether your account can use the model there.